Selecting a new data source for a query or analysis triggers a required step in the Allium blockchain data plugin for Claude, according to the plugin's listing. The step pairs an analytical question with whichever Allium resource fits it, which may be a table, a metric, a dashboard or a realtime endpoint. The component that handles this pairing is `data-matching`.